The DevRev plugin for Claude has three tools for tickets and three for enhancements in a DevRev workspace.

- Tickets: `create_ticket`, `update_ticket`, `get_ticket`
- Enhancements: `get_enhancement`, `update_enhancement`, `list_enhancements`

The two sets share the get and update verbs. They differ in the third tool, which is a create tool for tickets and a list tool for enhancements.